**Three of us need to write up the results of a Claude Science analysis. What's the best way to work on one draft together?**

Use Claude Docs. Ask Claude for a doc with a request like this:

```
Turn these results into a Claude Doc I can share with my lab.
```

Open the doc and select **Share** to invite your co-authors. In Claude Docs, people with edit access can write at the same time, leave comments, and ask Claude for changes.

This differs from selecting **Share** at the top of a Claude Science chat, which gives people a view-only snapshot. For joint writing, share the doc and make sure your co-authors have edit access.